Zero cache reads on a repeated request is the failing result when Claude API prompt caching is under test. If two requests match byte for byte and the later one still shows `cache_read_input_tokens` at 0, none of its input came from the cache. A test script should turn that outcome into a non-zero exit code, which is how the cache probe behaves. One possible cause to check is prompt length: the minimum cacheable prefix is set per model, so a short prompt may stop caching after a model change.